**Run stopped moving at the spending cap. Restart from scratch?**

No. When a Claude Managed Agents (beta) session reaches its session budget, its dynamic workflow runs pause. You have two ways to get them going again: raise the budget or remove it. Either action resumes the runs that the budget paused. If you raise it, remember that `max_list_cost.amount` is in cents, so `"500"` means $5.

On the primary thread's event stream, a paused run is reported by `workflow_run.status_idle`, though that event doesn't say why the run was paused. A resume after a pause at the budget sends `workflow_run.status_running` again. A run has finished only when `workflow_run.status_ended` arrives, since that is always its last status event.